**I've written two hook callbacks for the Python Agent SDK, a Bash validator and a tool logger. Do I pass them straight to `query()`?**

Not directly. They go into the `hooks` option of `ClaudeAgentOptions`, and that options object is what you hand to `query()`. The option is a dict: each key is an event name such as `"PreToolUse"` or `"PostToolUse"`, and each value is a list of `HookMatcher` objects wrapping your callbacks. With your two functions named `validate_bash_command` and `log_tool_use`:

```python
import asyncio
from claude_agent_sdk import query, ClaudeAgentOptions, HookMatcher

options = ClaudeAgentOptions(
    hooks={
        "PreToolUse": [
            HookMatcher(matcher="Bash", hooks=[validate_bash_command], timeout=120),
            HookMatcher(hooks=[log_tool_use]),
        ],
        "PostToolUse": [HookMatcher(hooks=[log_tool_use])],
    }
)


async def main():
    async for message in query(prompt="Analyze this codebase", options=options):
        print(message)


asyncio.run(main())
```

One callback can be registered under several events, as the logger is here.